Priya maintains a small inventory service and spends her whole day in a shell. Whenever she wants help from Claude, she switches to a browser, pastes in a chunk of code, waits, and carries the answer back to her editor by hand. By afternoon she has lost track of which window holds which version.

Claude Code fits the way she already works. It is a coding assistant built for the terminal, and it runs directly in the command line, so Claude is available in the same window where Priya does everything else. It can help with any coding task or project she has open. After installing it, she starts it with one command:

```
claude
```

The first run asks her to log in to her Anthropic account. From then on she can ask for help without leaving the shell.